**Decide the geography before the session starts**

Once a Claude Managed Agents session exists, its geography pin stays as it was at creation. Running work under a different pin means creating a new session. The agent's `model` object can hold the value, and a `model` override passed while creating a session can set or clear it for that session alone. In both cases the field is `inference_geo`:

```json
{"id": "claude-opus-5-6", "inference_geo": "global"}
```